**`exec` probes with `--health-host 127.0.0.1`**

An `exec` probe that requests `127.0.0.1` replaces Kubernetes `httpGet` and `tcpSocket` probes of the health port once the Claude Code self-hosted runner orchestrator runs with `--health-host 127.0.0.1`, which serves `/healthz` and `/metrics` on loopback only. The swap matters because Kubernetes restarts a container whose liveness probe fails. This probe targets port `8080`, the `--health-port` default, and needs `curl` in the image. Keep `--noproxy "*"` so that `curl` ignores proxy variables such as `http_proxy`. Self-hosted environments are in public beta on Team and Enterprise plans.

```yaml
livenessProbe:
  exec:
    command: ["curl", "-fsS", "--noproxy", "*", "127.0.0.1:8080/healthz"]
```